**Lossy compression for Claude API images**

Lossy compression, using a format such as JPEG or WebP in lossy mode, shrinks images before they go to the Claude API. Smaller requests can reduce latency. The cost is compression artifacts, which can hurt the performance of vision models such as Claude Opus 5.6, particularly when an image has been through multiple compression passes. Heavy JPEG compression, for example, can leave text difficult to read. The way to confirm that the settings suit the task is to inspect the actual images that are sent to the API.